**Resemblance that comes from function**

Two products can look alike because the job they do dictates certain features, and a resemblance of that kind may lie beyond what a design patent covers. Protection extends to the ornamental aspects of a design and leaves functional aspects out. Anthropic's `/ip-legal:infringement-triage` skill, found in the claude-for-legal repository, calls this check the functional-vs-ornamental filter and has Claude raise it as a flag for the attorney without deciding the scope question.